Credentials in a Claude Tag Bundle let Claude work with outside services, and their secrets are unreadable through the Claude Tag API. A Bundle is a named set of access attached to Slack channels or workspaces. The API can change a Bundle's credentials, but none of its endpoints returns a credential's secret. The Claude Tag API is in beta and available only to Claude Enterprise organizations.